# How to display peer messages in a TypeScript Agent SDK app

A peer message is one that another agent sends into your session. The sender is an in-process teammate, a subagent, or a cross-session peer, meaning another of your Claude Code sessions. Its `origin` has `kind: "peer"`. Showing such a message in an app built on `@anthropic-ai/claude-agent-sdk` takes two steps.

**Step 1: ask for the messages on the stream.** Pass `{ "replay-user-messages": null }` as the `extraArgs` option:

```typescript
import { query } from "@anthropic-ai/claude-agent-sdk";

for await (const message of query({
  prompt: "Hello",
  options: { extraArgs: { "replay-user-messages": null } },
})) {
  console.log(message);
}
```

Peer messages then arrive as replayed user messages. Each one carries its `origin`, and its text is in `message.content`. If you leave the option out, the only place a peer message's `origin` shows up is the result of a turn that the peer message itself started.

**Step 2: choose what to draw.** The peer origin offers two fields for display. `name` is the sender's display name, and `body` is the text between the `<cross-session-message>` or `<agent-message>` tags. Render both. Because `body` can be absent, the app needs a fallback: print the message text as plain text, keeping its tags and any notes that Claude Code or the desktop app added.

**Older versions.** On Claude Code releases before v2.1.299, use that plain-text fallback for every peer message, even when `body` is present. In those versions the `body` field of a merged turn holds only the first message, so a view built on `body` would leave out the others.